A frontend developer's project tidies its code with a formatter. She wonders what happens in Claude Code when that formatter rewrites a file that was already read, and whether a file printed in the shell must be opened a second time before it can be changed.

Claude Code 2.1.89 covered both cases. The `Edit` tool now works on files viewed through `Bash` with `sed -n` or `cat`, and a separate `Read` call is no longer required first. Viewing a file with either command is enough for an edit to follow.

For the formatter, the Bash tool now warns when a formatter or linter command modifies files that were previously read. The warning is there to prevent stale-edit errors, in which an edit is based on an outdated view of the file.